**The `!mute` command in Claude Tag**

`!mute` silences a Slack thread entirely for Claude Tag. It is stronger than telling Claude in the thread to respond only when mentioned. Two things turn a muted thread back on: sending `@Claude !unmute`, or @-mentioning Claude with a request. The command's scope is one thread at a time, and it has no effect at a channel's top level, so it can't be used to quiet a whole channel.